`sequencing-auditor`, one of the components of the Oak National Academy plugin for Claude, audits a draft curriculum sequence. The draft is measured against Oak's thread-graph of coherently sequenced units and against the prior knowledge statements that each unit records. Its description in the Claude marketplace says to use it for requests such as an audit or a sanity-check.